**Walkthrough: when an AI agent at Uber acts outside its bounds**

Uber Chief Information Security Officer Philip Martin, in an interview that Anthropic published on October 13, 2026, described the pieces Uber relies on when an agent goes beyond its limits. They can be followed from the risk to the decision.

**The risk.** Martin compared frontier models to employees. Companies run insider threat programs for their people, accepting monitoring and sometimes onerous data retention, because humans occasionally act outside the bounds of their role. Models may likewise be directed to act outside expected constraints, so he considered an insider threat program for models essential to a safe and secure rollout.

**Uber's own signal.** AI Detection and Response (ADR) is a product that Uber open-sourced. It is designed to collect real-time telemetry, and to act in real time, inside the agent harnesses that Uber deploys.

**Anthropic's signal.** Alongside its own view of agent activity, Uber has output from Anthropic's classifier. Martin said ADR complements Anthropic's safeguards.

**Combining the signals.** Uber can integrate both into its overall detection environment, which Martin likened to a traditional cybersecurity one. The enhanced data lets Uber detect an agent acting outside its bounds and respond in real time.

**The decision.** Uber worked with Anthropic's team on Enterprise Frontier Safeguards, and Martin said they leave Uber in control of its data, of risk mitigation and of the actions taken after a safeguard is triggered. The design showed him that Anthropic had heard Uber's feedback and had put Uber "in the driver's seat." He described safe and effective use of the models as a responsibility that Uber and Anthropic share.